Local and remote session transcripts from Anthropic's Compliance API share the same basic limits. A local transcript covers a session on a user's machine, and a remote one covers a session in the cloud. Each carries user prompts, assistant responses and tool activity, and nothing beyond those. Thinking blocks are omitted, as are images and other binary content. Tool definitions and MCP server configuration are excluded from both kinds too.